Easier distribution of skills across an organization's teams was a goal Anthropic named for future work on Claude. To reach it, Anthropic said it was working toward enterprise-wide deployment capabilities and simpler workflows for creating skills. The statement was made at the introduction of Agent Skills, the feature that lets Claude load folders of instructions, scripts, and resources for specific tasks.